`DEFAULT_MODEL` is the constant that stores the model ID `claude-haiku-5-5` (Claude Haiku 5.5) in Anthropic's Python ticket classifier. The deployment version and the evaluation version both define it, both create their Claude API client with `anthropic.Anthropic()`, and both pair the model with `max_tokens=2048` and `output_config={"effort": "low"}`. Here `classification_prompt` is the prompt text containing the ticket.

```python
client = anthropic.Anthropic()
DEFAULT_MODEL = "claude-haiku-5-5"

message = client.messages.create(
    model=DEFAULT_MODEL,
    max_tokens=2048,
    output_config={"effort": "low"},
    messages=[{"role": "user", "content": classification_prompt}],
)
```